**Briefing: isolation controls in Tier 3 of the Agent SDK hosting cookbook**

Tier 3 of the Claude Agent SDK hosting cookbook, found in anthropics/claude-cookbooks at `claude_agent_sdk/hosting/kubernetes`, runs an agent on a Kubernetes cluster. Its isolation works at three levels: between sessions, between an agent and the network, and between tenants.

**Sessions.** Every session gets its own isolated pod. Network-level controls around those pods ensure that they can reach only the Anthropic API.

**Outbound traffic.** Agents run arbitrary code, so the tier restricts where that code can connect. A NetworkPolicy blocks all outbound traffic from agent pods except traffic to the egress proxy on port 443 and DNS traffic on port 53. Connections aimed at the internet, at other services or at other namespaces are dropped at the network level.

**The permitted path.** The egress proxy is the route from an agent pod to the API. It terminates the TLS connection coming from the agent and then re-encrypts the request to Anthropic's API at `api.anthropic.com`.

**Tenants.** Clients reach agents through a gateway, and a tenant is the caller identified by the bearer token on a request. When a session is created, the gateway records the creating tenant in Redis, and it checks that record on every later request. Two failures have defined responses. A request that carries another tenant's token receives a `403` with this body:

```
{"detail":"session belongs to another tenant"}
```

A request that carries no token at all receives `401`.